**Q: I'm building the variables for TRES Finance's `createSubTransactionRollupRules` mutation. How is each entry laid out, and what goes at the top level versus inside a nested object?**

Every key is camelCase. The top level holds `name`, `interval` and `createdBy`, and a nested `rule` object holds the fields that define which sub-transactions the rollup rule claims. The tres-rollup-rules skill in the TRES Finance plugin for Claude Code gives this example:

```json
{
  "name": "ETH outflow gas — wallet-1 (daily)",
  "interval": "DAY",
  "createdBy": "AI",
  "rule": {
    "internalAccountId": 123,
    "assetId": "ethereum_native",
    "platform": "ETHEREUM",
    "balanceFactor": "OUTFLOW",
    "fees": "ONLY",
    "methodIds": ["0x573ade81"]
  }
}
```

`internalAccountId` identifies the wallet and is an integer. `assetId` is the asset key, `balanceFactor` is the direction, and `methodIds` is an optional list filter.